A reporting threshold tells Claude Opus 4.8 which code-review findings to keep when it finds and filters issues in a single pass. The threshold should be concrete, so qualitative terms such as "important" are best avoided. An example of a concrete one:

```text
report any bugs that could cause incorrect behavior, a test failure, or a misleading result; only omit nits like pure style or naming preferences.
```

It names three consequences that make a bug reportable and limits omissions to nits.